To walk into a renewal call with a single page of prep, a negotiator asks Claude Cowork for two outputs. First comes a comparison of the current agreement and the renewal proposal, with "every material change" set out in a redline table under the columns "clause, current, proposed, our position." Second comes a brief covering "our leverage, their likely pushback, three asks ranked by value, and the walk-away line," held to one page. These requests make up the prompt in Claude Academy's "Prep the vendor negotiation" use case.